Event planners at a conference venue keep pinging the internal tools developer for room capacities and catering menus. He has put that data behind a Model Context Protocol (MCP) server on the venue's private network, and the planners already do their writing in claude.ai. He has no wish to build an app; he wants Claude to use the server where the planners work.

MCP tunnels in Claude Enterprise match this case. An MCP tunnel gives Claude a path to a server inside a private network, and Claude Enterprise is the product for an organization's members who work in claude.ai. The feature is available there, and the way in is to ask the organization's Anthropic account team for access.

The Claude Platform research preview of MCP tunnels is a different route, intended for apps and agents built with the Messages API or Claude Managed Agents.